Remediating in hours rather than days or weeks becomes something teams can do with confidence thanks to Claude Opus's code reasoning and automated stability testing, Anthropic wrote on May 21, 2026 about a Deloitte offering. A single workflow there spans discovery, validation, prioritization, and remediation, and it covers designing countermeasures where no patch exists. The offering is Deloitte's Continuous Threat Exposure Management, or CTEM, which is built on Deloitte Ascend.